**Claude Opus 5.5 as the model to keep while awaiting confirmation**

Claude Opus 5.5 is the model to stay on for Amazon Bedrock customers who need zero data retention and whose account isn't yet confirmed for Claude Opus 5.6. The confirmation comes from your AWS or Anthropic account team. Until it arrives, Claude Opus 5.6 runs on Bedrock only in a data retention mode that retains prompts and responses, so the move to it should wait.